**Decision guide: choosing the home organization for user profiles**

Platforms, gateways and API resellers can register each end customer as a *user profile*. A profile is a record with a `uprof_` ID that attributes Claude requests to that customer, so a safety enforcement action can apply to the customer instead of the whole organization. Profiles are created through the `/v1/user_profiles` endpoints, which Amazon Bedrock, Vertex AI and Microsoft Foundry do not have. If your inference runs on one of those three, the profiles must be created in a different organization, and your cloud account must be linked to that organization.

| Requests go through | Create the profiles in | Link this to that organization before sending an ID |
| --- | --- | --- |
| Amazon Bedrock | A Claude API organization, or one on Claude Platform on AWS | Your AWS account |
| Vertex AI | A Claude API organization, or one on Claude Platform on AWS | Your Google Cloud project |
| Microsoft Foundry | A Claude API organization | The organization that holds your Foundry resource |

Three questions settle the choice.

1. *Is Foundry in the mix?* Create those profiles in a Claude API organization, because the Claude Platform on AWS option covers Bedrock and Vertex AI only. Also check how each deployment is hosted, since attribution on Foundry applies only to deployments hosted on Anthropic.
2. *Do you use only Bedrock or Vertex AI?* Either kind of organization works, so a team that already has an organization on Claude Platform on AWS can create its profiles there.
3. *Is the link in place?* Linking comes before the first request that carries an ID, and it points to the organization where the profiles were created.

The platform steps are at `https://platform.claude.com/docs/en/manage-claude/user-profiles/platforms.md`.